**Q: I heard every Claude Managed Agents session should use an outcome with a rubric. I'm building a chat assistant that takes questions all day, so do I set one outcome per question?**

No. An outcome, where the harness grades work against a rubric and iterates, is the default only when the job is one checkable deliverable like a report or a PR. Your assistant fits a conversational kickoff. That is the right start for interactive jobs, such as a chat surface or a run that a human steers along the way, and for jobs that answer a stream of questions or requests. In that streaming case you don't set an outcome per answer. If a separate job yields a single dataset or artifact, use an outcome for that one.